Remote Control decides which distant sessions Claude Code lists for cross-session messaging, the exchange of text between your sessions. A cloud session appears only while the current session is connected to Remote Control. A session on another of your machines has two conditions: it must itself run with Remote Control, and the current session must be connected as well. The `/list-agents` command shows the resulting list.